A `user_profile_action_url` object is what the Claude API returns from `POST /v1/user_profiles/{id}/action_urls` when you create a Verification Portal enrollment link for an end customer's user profile. It holds the link in `url` and the time the link stops working in `expires_at`:

```json
{
  "type": "user_profile_action_url",
  "url": "https://portal.anthropic.com/enroll?enrollment_token=...",
  "expires_at": "2026-03-15T11:00:00Z"
}
```

The URL's format can change, so don't parse it and don't construct one yourself.